`claude-code/testing` is the module a Claude Code mod's tests import `expect` and `test` from. Each test is written as `test('name', async ($, on) => { ... })`, and its job is to fire the events the mod's hooks handle and then check what those hooks did. A TypeScript test for a mod called `first-mod` is saved at a path such as `first-mod/tests/first-mod.test.ts`:

```typescript
import { expect, test } from 'claude-code/testing'

test('name', async ($, on) => { ... })
```